**What does `This plan cannot be applied:` mean?** *New to the `ant` CLI. A colleague deleted our memory store in the Claude Console, its YAML file is still in the repo, and I expected it to come back.*

`ant apply` noticed that a resource tracked in `claude-lock.json` changed outside your files. Whenever such a resource was edited, archived or deleted elsewhere, the plan ends with that line and the reason, and the command exits with `refusing to apply`.

To go ahead, add `--force`, which overwrites an outside edit or creates a replacement resource. For your deleted memory store, that means a replacement.

Ask around first. The flag also overwrites other changes that people made outside the files, so confirm that nobody has edits there that they want to keep.